**Q: I'm skimming the plugin-dev plugin before publishing my first slash command. Does its marketplace guidance boil down to a checklist of principles somewhere?**

Yes. In the GitHub repository anthropics/claude-plugins-official, the plugin-dev plugin's command-development skill includes a reference file called `marketplace-considerations.md`. That file closes with a "Best Practices Summary" for Claude Code slash commands meant to be distributed through marketplaces. The summary lists fifteen principles, arranged in three groups of five. The groups are Distribution Design, Marketplace Success and Quality Standards. Each principle is a one-word or hyphenated label, such as Universal or Discoverable, followed by a short definition. The full path is `plugins/plugin-dev/skills/command-development/references/marketplace-considerations.md`.